Performance reviews are one area of HR data that Claude can reach through a Claude Marketplace plugin, and five tools cover it. Review cycles appear in the names `get_performance_review_cycles` and `performance_review_cycle_insights`. Participants and participation appear in `get_performance_review_participants` and `performance_review_participation_insights`, while reviewers appear in `get_performance_review_reviewers`. The plugin that lists these tools is Shapes, and the connector that provides them is Shapes MCP.